`max_tokens` and the task budget are the two token limits for a Claude API task. `max_tokens` is the stop: the API enforces it, the model can't see it, and it applies to one response. The task budget is the signal: it runs across the whole agent loop as one allowance shared by every request, the model sees it counting down, and nothing enforces it.